**Q: What do `WITH`, `W/OUT`, and `Δ` mean in `claude plugin eval` output?**

They compare your Claude Code plugin against a no-plugin baseline. When a plugin is under test, each case normally runs in two arms. The with-arm is the case's runs with the plugin loaded, and the without-arm is the same number of runs without it. `WITH` and `W/OUT` are those two scores. `Δ` is the with-arm score minus the without-arm score, so it shows what the plugin contributes. The summary and the report both show all three. A case runs the with-arm only, with no `W/OUT` or `Δ`, if you pass `--ablation none`. With a path target such as `.`, that is also the default for a case that resumes a transcript through `context.history_file` or whose plugin wasn't found.